Three Regions in use means three runs of the same setup command. That is the situation for a company on Amazon Bedrock that serves Claude Opus 5.6 or Claude Fable models to customers who don't use Enterprise Frontier Safeguards (EFS). A single run sets the AWS account's retention mode only in the Region that it names, so only the `--region` value changes from run to run while `--mode` stays `aws_review`. The AWS CLI command is `aws bedrock put-account-data-retention`, shown here with the Region's name held in a shell variable:

```bash
aws bedrock put-account-data-retention --mode aws_review --region "$REGION"
```